Before writing any application code, Lena wants to try one thing from her terminal: get an enrollment link for a test customer who has a user profile on the Claude API. She has an API key and the profile's `uprof_...` ID in environment variables.

One curl call to the Create Action URL endpoint does it. The endpoint creates a link that sends the profile's end customer to the Verification Portal, and the `enroll_end_user` action means that the end-user enrolls in a program.

```bash
curl https://api.anthropic.com/v1/user_profiles/$USER_PROFILE_ID/action_urls \
    -H 'Content-Type: application/json' \
    -H 'anthropic-version: 2026-10-21' \
    -H "Authorization: Bearer $ANTHROPIC_API_KEY" \
    -d '{"action": {"type": "enroll_end_user"}}'
```

The profile ID goes in the path, the key goes in the `Authorization` header as a bearer token, and the action goes in the JSON body. A successful reply contains `type`, `expires_at` and `url`.